**Q: I've been reusing the Claude Cookbook's `agent_visualizer` helpers for my Python Agent SDK agents. I figured they'd cover a dynamic workflow too, but I'm not seeing its progress. Why?**

A: Those helpers don't cover the events that workflows emit. A Claude Code dynamic workflow, a background orchestration script that coordinates subagents, sends `TaskProgressMessage` and `TaskNotificationMessage` events through the `query()` stream. A workflow logger has to handle these message types itself, and a small hand-rolled loop is enough:

```python
async for msg in query(prompt=prompt, options=options):
    if isinstance(msg, TaskProgressMessage):
        print(msg.usage.get("total_tokens", 0), "tokens")
    elif isinstance(msg, TaskNotificationMessage):
        print(f"[{msg.status.capitalize()}] {msg.summary}")
```

Use `claude-agent-sdk` 0.2.90 or later, since those versions bundle a Claude Code CLI that supports dynamic workflows.